Rosa runs a small candle shop and pays for ads on Facebook and Instagram. She already uses Claude for other work and wonders whether she can handle her advertising there too, from setting up a campaign to checking how it did.

The Claude marketplace lists a plugin for this called Meta Ads by Markifact. Its purpose is to create, manage and report on Meta Ads in Claude, where Meta Ads means ads on Facebook and Instagram. Those three jobs match what Rosa wants to do. The plugin is made by Markifact, and the marketplace files it under two categories, Marketing and APIs. To get it, Rosa opens the listing at claude.com/marketplace/plugins/meta-ads-by-markifact and uses the "Add to Claude" link, which opens in a new tab.